**I found SEP-2640 while reading about skills and MCP. Can I build straight from it?**

Treat it as background and check your work against the current Model Context Protocol (MCP) specification. SEP-2640, titled "Skills Extension", is an Extensions Track proposal created on 2026-04-23 on behalf of the Skills Over MCP Working Group. Its status is Final, and it is kept as a historical record of the design as accepted. Anything that changed in the protocol after finalization does not appear in it. For authoritative requirements, go to the current MCP specification and its changelog. The proposal is still useful for understanding how Agent Skills were designed to be served over MCP and why.